Linking the way people use AI tools to better business results still takes "a lot of leaps of faith," in the words of Slack Chief Product Officer Jaime DeLanghe. Anthropic's write-up of its conversation with her holds that the link cannot be cleanly proven and that neither a dashboard nor a usage stat will establish it, so leaders need to be prepared to rely on their own judgment. That write-up is the article "Turning conversation into knowledge: how Slack builds human-agent teams."